SEP-2322 (Multi Round-Trip Requests), a Model Context Protocol (MCP) proposal created on 2026-02-03, optimizes for ephemeral tools running in horizontally scaled, load-balanced services. Ephemeral tools are those that accumulate no state on the server side. The proposal chose this target for two stated reasons: the vast majority of MCP tools will be ephemeral, and deploying tools in a horizontally scaled, load-balanced service is extremely common.